An operations manager at a consultancy is asked to judge, before anyone installs it, how much ground a government-data integration for Claude really covers. She wants a count and a rough map of its functions.

The GovTribe listing in the Claude marketplace provides 24 tools. One is named `Documentation`. The other 23 are search tools, and each name begins with `Search_`. They cover federal contracts, federal grants, state and local contracts, defense programs, vendors, contacts, files, news and category codes.

The names make the map easy to draw. Twelve start with `Search_Federal_`, such as `Search_Federal_Contract_Awards` and `Search_Federal_Grant_Programs`. Four start with `Search_State_And_Local_`. The remaining seven are `Search_Major_Defense_Programs`, `Search_Vendors`, `Search_Contacts`, `Search_Government_Files`, `Search_Government_Related_News_Articles`, `Search_Naics_Categories` and `Search_Psc_Categories`. With `Documentation`, that accounts for all 24.